Free-form labels that a platform wants to keep on a Claude API user profile go into a key-value map limited to 16 pairs, 64 characters per key and 512 characters per value. That map is `metadata`. The real-world name of the individual or company belongs in a separate field, `name`, which is `null` while the platform has not provided it. When the platform resells Claude access to a company, the profile has `access_type` `passthrough`, and the `name` field holds the name of that company.